**`content` after a turn resumes**

`content` delivers whole blocks in Resumable Messages, the beta Claude API feature that lets a turn span several requests. A block may start in one request and finish in a later one. Once it completes, it appears in `content` with all of its output from every request. The application never has to join two parts of a block.